`.claude/settings.local.json` holds Claude Code settings that affect only you in one project. Claude Code applies it over the committed `.claude/settings.json`, so a personal exception needs no commit. Suppose the committed file contains this:

```json
{
  "model": "claude-sonnet-5"
}
```

To use Opus instead, save this in `.claude/settings.local.json` inside the project:

```json
{
  "model": "claude-opus-5-5"
}
```

Only your sessions change model; teammates keep the committed value.